`split` is the variable that marks the cut in Anthropic's Python example of keep-tail compaction on the Claude API (beta `compact-2026-09-04`), where older turns are summarized and recent ones stay verbatim.

```python
KEEP_TURNS = 2
split = -2 * KEEP_TURNS
older, recent = history[:split], history[split:]
```

One turn counts as a `user` message plus one assistant reply. Keeping two turns puts the cut four messages from the end, so `recent` opens with a `user` message. The compaction request receives `older` as its `messages`.